**Fyxer plugin for Claude: how many tools, and what are they called?**

There are eight. The Fyxer listing in the Claude marketplace names them in this order:

- `search_context`
- `find_recordings`
- `search_meetings`
- `get_recording`
- `get_meeting`
- `get_transcript`
- `draft_email`
- `resolve_person`

The listing gives the names without a description of each tool. It does describe the plugin as a whole: Fyxer searches your inbox, answers questions across inbox and meeting notes, pulls up meeting summaries and transcripts, and drafts replies in your voice. Five of the eight names refer to meetings, recordings or transcripts, and `draft_email` is the only name that mentions email.